# Decision Guide: How Deep to Go in the Zoom Windows Meeting SDK

The Zoom plugin's singleton-hierarchy guide, in Anthropic's knowledge-work-plugins repository, ties each depth of the SDK to a purpose. Services at Level 1 manage lifecycle and are created once, then destroyed at cleanup. Controllers at Level 2 cover one feature domain each. Helpers at Level 3 give role-based access that differs for host and attendee, and batch helpers at Level 4 trade N separate calls for one bulk operation. These questions show where to stop.

**Is the task about AI Companion?** Call `GetMeetingAICompanionController()` on `IMeetingService`. For AI Smart Summary, continue to `GetMeetingAICompanionSmartSummaryHelper()`. For AI Query, continue to `GetMeetingAICompanionQueryHelper()`.

**Is it about a camera or the gallery?** Start with `GetMeetingVideoController()` and pick one helper:
- A remote camera uses `GetMeetingCameraHelper()`.
- The local camera device uses `GetMyCameraController()`.
- The order of videos in the gallery uses `GetSetVideoOrderHelper()`.

**Is it annotation?** This feature is Windows-only. `GetAnnotationController()` on `IMeetingService` is the entry point, and an app with Custom UI goes one step further to `GetCustomizedAnnotationController()`.

**Is it a bulk job?** Only two paths reach the maximum depth of 4. Creating many breakout rooms leads from `IMeetingService` through `IMeetingBOController` and `IBOCreator` to `IBatchCreateBOHelper`. Working on contacts in bulk starts from a different root, `IAuthService`, and passes through `INotificationServiceHelper` and `IPresenceHelper` to `IBatchRequestContactHelper`.